Step 11 of the `validate-plugins` action in anthropics/claude-plugins-community is the invariants step. It applies hardening rules numbered I1 to I9 to the full Claude plugin marketplace. The rules cover sort order, duplicate entries, bounds on descriptions, https-only sources, a required SHA pin, a filename that matches the entry, no direct edit of the assembled marketplace file, existence of vendored paths, and the absence of shell metacharacters.